Combining a user's own customer relationship management (CRM) records and conversation history with ZoomInfo data is a job for one group of tools available to Claude. Other high-value data sources can go into the blend as well. The tools that do this are the deep research tools, part of the ZoomInfo plugin in the Claude plugin marketplace.